A QA team has an agent that clicks through a desktop accounting program to test new builds. After they point it at Claude Opus 5.6, it stops working with a 400: `does not support tool types: computer_20251124`.

That older computer tool is rejected on Claude Opus 5.6 and Claude Sonnet 5.6, on Claude Opus 5.5 on the Claude API, and on Claude Fable 5.2 and Claude Mythos 5.2 anywhere except Amazon Bedrock. The replacement is the computer toolset, whose definition is:

```json
{"type": "computer_toolset_20260801"}
```

It takes no beta header, no `name` and no display size, so the team deletes those from the old setup. Swapping the definition is only part of the job. The agent loop, the code that executes the model's tool calls, must also be updated to handle calls to the toolset's member tools.